The Zoom Video SDK JWT, as generated in the Linux troubleshooting guide of the Zoom plugin for Claude, is signed with the SDK secret using HS256. Its payload carries `app_key` (the SDK key), `iat` backdated by 30 seconds, `exp` 7200 seconds ahead of the current time, `tpc`, which must exactly match `sessionName`, and `role_type`, where 0 is a participant and 1 a host.

```python
import jwt
import time

payload = {
    "app_key": SDK_KEY,
    "iat": int(time.time()) - 30,
    "exp": int(time.time()) + 7200,
    "tpc": "exact-session-name",  # MUST match sessionName
    "role_type": 1  # 0=participant, 1=host
}
token = jwt.encode(payload, SDK_SECRET, algorithm="HS256")
```